**Turn 5 of the Claude Cookbook's all-three-primitives run**

Turn 5 was where context collapsed in the Claude Cookbook's run with clearing, compaction and memory all active (March 20, 2026). Tool-result clearing, the Claude API edit `clear_tool_uses_20250919`, removed 2 tool results and freed about 81,993 tokens. Compaction, the edit `compact_20260112`, then replaced the prior turns with a summary of about 2,839 tokens. Context had measured 169,938 tokens at turn 4; at turn 6 it measured 4,901. The run used beta features with triggers tuned for demonstration, so the figures describe that one session.